The `delivery` field, which attributes a message that a remote session received outside its own turns, behaves differently depending on why content is missing in Anthropic's Compliance API remote session messages. If content is withheld for size, `delivery` is kept. If content could not be read, a `poll_event` has `delivery` null. Other types then carry only `type`, with every other field null, or they may have `delivery` null if stored before 2026-08-17 UTC.